**Note to a new teammate: our three Claude services and the prefix check**

Hi Priya,

You asked why one of our services got a code change last sprint and the others didn't. The reason is the prefix check. Claude Platform runs it on each request that returns thinking blocks to a model with preserved thinking, and it fails when `system`, `tools` or an earlier message differs from what Claude saw when it wrote a block.

**The ticket classifier** calls no model with preserved thinking, so there was nothing to do.

**The research agent** runs on Claude Managed Agents, which manages the conversation history. That exempts us from changes, as it would if Claude Code or claude.ai held the history.

**The operations helper** uses the Claude Agent SDK with `claude-opus-5-6` (Claude Opus 5.6). The SDK manages the history there too, but that exemption carries a condition: the system prompt that we give the SDK must stay the same. Ours didn't. We regenerated it with today's date, and a date in the system prompt rolls over at midnight. That changes the prefix of the thinking already in the conversation, makes that thinking invalid and can fail the next request. The prompt is now fixed, and the date is stated in the newest turn. A mode value would go in the same place.

When you build the next service with direct Claude API calls, keep it append-only, and check the route that its requests travel. Append-only code is clear of the check only when nothing rewrites its requests in transit. If a library, proxy or gateway sits in between, compare its output with what your code handed it.

Marc